"Remove," an option in Claude's Settings > Capabilities > Saved logins, deletes the password, site, and username from your saved logins, the website credentials Claude uses to sign in for you. The removal can't be undone. It doesn't sign Claude out of sites where it's already signed in; to end such a session, ask Claude to sign out or take control of the browser and sign out yourself. Saved logins are in beta, rolling out gradually on Pro, Max, and Ultra plans in the US.